**With most APIs I've used, an update merges my changes. Does `sessions.update()` in Managed Agents merge tool arrays too?**

It does not merge. In Claude Managed Agents, the `tools` and `mcp_servers` arrays that you pass to `sessions.update()` replace the session's current arrays in full. Adding one tool takes three steps: `GET` the session, add the tool to the list that comes back, and `POST` the whole list again while the session is `idle`.

Completeness applies inside the entries as well. Keep the toolset's `default_config` and `configs`, and keep the `permission_policy` on each custom tool. If those are dropped, the policy reverts to `always_allow` and the web tools come back on. Editing the fetched list, instead of writing a fresh one, makes those settings easier to preserve.